An `ant__...` name on a custom tool causes Claude Managed Agents (beta) to refuse a new session with a 400. The check covers three places: the session's own agent, evaluated after any overrides, each agent in its roster, and each agent in `workflows.predefined_agents`, the list that dynamic workflow runs draw on. Sessions that already exist go on unaffected. An agent holding such a tool accepts only an update that sends `tools` with no `ant__` name, which is how the tool gets renamed or removed.